Step 1 of the Claude Code Migration Kit builds three artifacts in parallel and audits them together: the rulebook, the dependency map and the gap inventory. The rulebook starts from `templates/RULEBOOK.md`, copied to `migration/RULEBOOK.md` in the target repo, and decides once every decision a translator could make two ways. Its meta-rule reads: "if two agents could answer differently, it goes in the rulebook." The user drafts it in a conversation with Claude. Agents then survey the codebase for facts, and adversarial reviewers audit it, each taking one mistake class.